An organization that already operates an LLM (large language model) gateway can send traffic through it to Claude models running on Amazon Bedrock, Google Cloud's Vertex AI or Microsoft Foundry. The alternative is to use a Claude account. Anthropic offers these two access paths for Claude for Microsoft 365, its four add-ins for Excel, PowerPoint, Word and Outlook.